When a demo project ends, Rafael's teardown program in Go should retire everything that the project set up on the Claude API. For the resource he created at `/v1/tunnels`, his editor's autocomplete offers nothing called `Delete`.

The method he needs is `client.Beta.Tunnels.Archive`, a beta method of the Anthropic Go SDK (anthropic-sdk-go). The Tunnels service has neither a `Delete` nor an `Update` method. Archiving is a POST request to /v1/tunnels/{tunnel_id}/archive. The call takes a context, the tunnel ID as a string and an `anthropic.BetaTunnelArchiveParams` value, and it hands back the tunnel as `*anthropic.BetaTunnel` together with an error.

```go
// client is an existing SDK client
tunnel, err := client.Beta.Tunnels.Archive(ctx, tunnelID, anthropic.BetaTunnelArchiveParams{})
if err != nil {
	return err
}
```